A legal operations manager is writing a one-page guide for the attorneys in her department. One entry has to say when they should sit down and go through suggested changes to the contract playbook, and what words will get them there.

For teams using Anthropic's Commercial Counsel plugin (`commercial-legal` in the anthropics/claude-for-legal repository), the relevant skill is `review-proposals`, which handles approving or rejecting pending playbook updates. Its description names the occasions for using it. The first is when the plugin's playbook-monitor agent has surfaced proposals. The second is when the user says "review playbook proposals" or "what playbook updates are pending". The third is when the user wants to step through deviation-driven playbook changes. Her guide can list both phrases exactly and add the direct command, `/commercial-legal:review-proposals`.